**Which params clash with `compaction`? My TypeScript tool runner uses stop sequences and a forced tool. Must I strip them by hand?**

Under the `compact-2026-09-04` beta, a compaction request returns only the compaction block (the summary) and never a reply. The API therefore doesn't accept `compaction` together with `context_management`, or with the params that only shape a reply:

- `stop_sequences`
- a `tool_choice` that forces a tool, meaning `any` or `tool`
- `output_config.format`, or the deprecated `output_format`
- the `output_config.format` of any entry in `fallbacks`

The Anthropic TypeScript SDK's tool runner handles this for you. After `runner.compactBeforeNextTurn()`, it leaves these params out of the compaction request and sends them again afterwards. One exception applies: the method throws if `context_management` has a `compact_*` edit.